**My prompts to Claude contain made-up product names. How can a language model deal with a word it has never seen, and does tokenization matter for that?**

Small tokens are what make it possible. Tokens, the smallest units of a language model, can be words, subwords, characters or bytes, and the smaller ones allow a model to handle uncommon or never-before-seen words such as your invented names. Larger tokens serve a different purpose: they improve data efficiency during both inference and pretraining, so they are used when possible. Tokenization does matter here. The method chosen can affect a model's performance, the size of its vocabulary, and its ability to handle out-of-vocabulary words.